**Q: What does the claude-for-legal /demand-intake skill want to know about bargaining position before I send a demand letter?**

Question 9 of the intake, on leverage and BATNA (a party's best alternative if no deal is reached), asks three things. First, what gives you, the sender, negotiating power: contractual rights, factual leverage, reputational leverage or commercial leverage. Second, what you will do if the recipient refuses, such as litigate, go public or accept a smaller outcome. Third, what the recipient's likely best alternative is.

The skill attaches a note to that last point: "If they don't think we'll sue, the demand is weak." The question belongs to the strategic block, which is asked for material demands or with `--full`.